**Checking whether a retry got its refund**

Noor runs a content moderation pipeline with live requests by day and batch jobs overnight. After a refusal she retries on a fallback model and attaches the code that should refund the cache-miss cost. She sees an outcome on daytime retries but nothing on the overnight ones.

That difference is by design in the beta Claude Messages API (POST `/v1/messages`). The code is the `fallback_credit_token` from a refusal's `stop_details`, and `usage.fallback_credit` reports its outcome. The outcome object is present on every response to a non-batch request that carried the token, in either redemption mode: resending the same body, or resending it with one appended `assistant` message. It is absent otherwise.

Batch items accept the token, ignore it, and carry no outcome object. To have the token considered, Noor must send the retry as a non-batch request before it expires, 5 minutes after the refusal.